**What Claude Desktop falls back to when a configuration fetch fails**

When the organization's configuration endpoint breaks mid-session, Claude Desktop relies on the last good response it received in that session. If none has arrived, the app remains in the degraded sign-in state. This fallback is the handling for a bootstrap fetch error, which covers redirect (`3xx`) answers and other non-2xx statuses such as `500`, apart from `401` and `403`. Two statuses from the bootstrap server avoid it by supplying configuration: `200`, which is parsed and applied, and `304`, which tells the app to reuse its cached copy.